While writing the HTTP handler for her Model Context Protocol (MCP) server, Fatima Zahra reaches the case where a client POSTs a JSON-RPC notification instead of a request. Her draft returns `200 OK` with an empty JSON object.

The Streamable HTTP transport sets exact rules here. If the server accepts the notification, it MUST return `202 Accepted` with no body:

```
HTTP/1.1 202 Accepted
```

If the server cannot accept it, it MUST return an HTTP error status such as `400 Bad Request`, and the body MAY be a JSON-RPC error response that has no `id`.

These rules describe transport mechanics. MCP revision 2026-07-28 defines no client-to-server notifications over Streamable HTTP in the core protocol, and it leaves header requirements for notification POSTs undefined. Fatima replaces her `200` with the `202` and error paths.